**Decision record: we keep client-side trimming and give up the retained thinking**

*Background.* Our legal-drafting chat runs on Claude Fable 5.1 through the Claude API. Under preserved thinking, the API uses a replayed `thinking` block only when the conversation before it is unchanged. Two trimmers break that, both with kind `blocks_removed`. The web client sends `messages[-N:]`, losing the oldest turns whole, which is `rolling_truncation`. The desktop client keeps `messages[0]` and the newest turns verbatim while cutting a run of older ones, which is `tail_kept`.

*Options considered.*

1. The `compact-2026-09-04` beta. Thinking in retained turns verifies behind an on-demand compaction block, but our window would have to summarize, because dropping alone does not qualify.
2. Server-side compaction or context editing.
3. Simple compaction: send a summary and the new turn, and replay nothing older.
4. Keep both trimmers and accept that the retained turns' thinking cannot verify.

*Decision.* Option 4 for now. It can be done in two ways with the same effect: send the `drop_block` mode of `prefix_mismatch_behavior` from the compaction onward, or strip that thinking ourselves, deterministically and with a record. We chose the recorded strip.

*Conditions.* No strip may happen in the middle of a tool round. We measure the effect and attach the results to this record.

*Related rule.* `system` and `tools` may be rendered afresh at three declared boundaries only: a new conversation, a reset that the user invokes, and a request after compaction that sends no thinking blocks. Falling back to another model is not on that list. A re-render that lasts into later requests on the model that produced the blocks is a break, and a fixed prompt per model can be one.